Before approving subscriptions for his analysts, a finance director asks whether an AI research tool has real traction and whether its users actually save time. Anthropic's customer story on You.com, a research and workflow platform that uses Claude among other large language models, gives three figures. Over the year before the story, You.com saw a 1000% revenue increase and hit 1 billion lifetime queries. Its users reported a 15% increase in productivity, or nearly 1 day of work saved per week. The director should note that the productivity number is what users themselves reported. The story presents these metrics as evidence that You.com helps people be more productive and does more than find information for them.